Is Claude active in a given Slack channel right now? The stored value may not settle it, because a Claude Tag channel can inherit `enabled` instead of setting it. What you need from Terraform is the value in effect once inheritance is applied. Query the channel's data source, `anthropic_beta_claude_tag_slack_channel`, and look at its `settings.enabled` attribute. The argument that switches the data source from stored values to effective ones is `include_inherited = true`. Claude Tag's beta API is available only to Claude Enterprise organizations.